Tier 3 and Tier 4 are the two medium-build-cost rungs of the seven-tier access ladder in Anthropic's Claude for Manufacturing plugin. Tier 3 is a documented API with a scoped custom MCP wrapper. It is real-time and maintained by you, the builder; API access may be a paid license tier, rate limits apply, and the vendor may deprecate the API. Tier 4 is a read-only database view or replica. It is near-real-time and maintained by you together with the customer's DBA (database administrator). Schema changes break it silently, and it may void vendor support.